**Q: What was actually wrong with using GitHub issues for MCP proposals? Plenty of projects do it.**

SEP-1850, accepted on 2025-11-28, named four problems with the issue-based process for Model Context Protocol (MCP) proposals, called SEPs:

1. **Scattered content.** A proposal was spread over GitHub issues, linked documents and pull requests, which made it difficult to review and archive.
2. **Awkward collaboration.** Keeping a long specification in an issue body made repeated edits and work by several contributors harder.
3. **Weak version control.** GitHub issues don't offer the versioning that Git-managed files do.
4. **Unclear status.** There was no clear mechanism to track status transitions or to keep different sources of truth consistent.

Those four problems motivated the move to markdown files reviewed through pull requests.